Gareth administers Claude for an engineering consultancy on an Enterprise plan. He keeps a calendar of changes that could alter what developers see in Claude Code, and he wants to know when connected tool servers may begin supplying extra slash commands without his team opting in.

The relevant change concerns MCP skills, also called Skills over MCP, where an MCP server provides skills alongside its tools. On January 21, 2027, MCP skills turn on by default for Team and Enterprise plans. Anthropic publishes guidance on who the change affects and how to keep MCP skills off, which Gareth should read before that date.

The feature works for claude.ai connectors, servers people add, and servers from plugins. It requires Claude Code v2.1.331 or later, and skills from claude.ai connectors require v2.1.347 or later.